**Naming a specific function in `tool_choice` worked on one Claude model and returned a 400 on another. Bug?**

That is known behavior. Claude's OpenAI SDK compatibility layer supports `tool_choice` with limits, and the limit varies by model. On some models, any setting that forces a tool call is rejected with a 400 error. That covers both ways of forcing one: the value `"required"` and a named function. Switching from the named function to `"required"` therefore won't help on the model that failed.

On those models, set `tool_choice` to `"auto"`. If your OpenAI SDK request also includes `parallel_tool_calls`, keep it, because that field is fully supported by the layer.